Does the run exist to produce one deliverable? That question settles the default first event of a Claude Managed Agents (beta) scheduled deployment, and it is the same question asked for ordinary sessions. A findings file from a compliance scan, a weekly report and a dataset each count as a single deliverable, so the deployment's `initial_events` open with `user.define_outcome` plus a starter rubric. If the run is a conversation, or nothing it outputs can be checked, the event to use is `user.message`.